# How to control which URLs the web fetch tool may retrieve in the Claude Messages API

The web fetch tool in the Claude Messages API (`POST /v1/messages`) draws its fetchable URLs from three places: client tool results, server tool results and user messages. The optional `url_sources` object on the tool definition has one field for each, named `client_tool_results`, `server_tool_results` and `user_input`. If you leave `url_sources` out, every source contributes.

**1. Declare the tool.** The types `web_fetch_20260209`, `web_fetch_20260309` and `web_fetch_20260318` all use the name `web_fetch`, and all three accept `url_sources`. They also share the optional fields `allowed_callers`, `allowed_domains`, `blocked_domains`, `cache_control`, `citations`, `defer_loading`, `max_content_tokens`, `max_uses` and `strict`.

**2. Choose the server tools that supply URLs.** Set `server_tool_results` to `all`, to `none`, or to an `only` or `except` list of server tool names taken from `tools[]`. Among server tools, only `web_search` and `web_fetch` results ever contribute.

**3. Decide about user messages.** The `user_input` field is a two-way switch. It takes `{"type": "all"}` or `{"type": "none"}` and has no list form.

This `tools` array lets the model fetch URLs that web search returned and shuts off the other sources:

```json
[
  {"type": "web_search_20260209", "name": "web_search"},
  {
    "type": "web_fetch_20260209",
    "name": "web_fetch",
    "url_sources": {
      "client_tool_results": {"type": "none"},
      "server_tool_results": {
        "type": "only",
        "tools": [{"type": "tool_reference", "name": "web_search"}]
      },
      "user_input": {"type": "none"}
    }
  }
]
```

Each entry in an `only` or `except` list is a `tool_reference` object whose `name` is the tool's name, here `web_search`.